**Q: Okay, we're sold on trying live co-browsing help for our forms, but I'm not sure where to begin. Is there a suggested sequence?**

A: There is a numbered list of six next steps at the end of the Form Completion Assistant use case in the partner-built Zoom plugin, which covers agents guiding customers through forms with the Zoom Cobrowse SDK:

1. Identify the high-abandon forms in your application.
2. Review the privacy requirements for your industry.
3. Set up an auth server using JWT authentication.
4. Integrate the customer SDK.
5. Train support agents on co-browsing and privacy controls.
6. Measure results and iterate based on analytics.

Steps 3 and 4 each point to a further reference, titled JWT Authentication and Customer Integration respectively.